**Our app has a "Who can link" setting. From the name I took it to be about Linked billing only. Can I ignore it if all we do is Claude sign-in?**

Check it, because it reaches sign-in too. The **Who can link** setting can limit signing in with Claude (a beta feature) to people who are members of your organization.

That can be surprising, since a request carrying only sign-in scopes (`openid`, `email`, `profile`, `offline_access`) and no `connection_type` needs no organization, and the approval page doesn't ask the person to select one. The restriction from the setting can apply anyway. Review it whether you want sign-in kept to your own members or available to people outside your organization.